Adding a delete marker and permanently deleting an object version are separate powers in customer-owned storage on Amazon S3 (Enterprise Frontier Safeguards, beta), and Anthropic holds them through different IAM roles. Placing delete markers under `slab/`, `media/` and `slab-manifest/`, without ever removing a version, falls to the role ending in `maintenance`. Listing `media/` and permanently deleting the object versions beneath it, and nothing beyond that, falls to the role ending in `media-erasure`.